Bubble is a visual app builder listed as a plugin in the Claude marketplace. Once it is added to Claude, a user can build web apps and native mobile apps on Bubble by working in Claude. The database, user accounts and hosting come with the platform. According to Bubble's listing, every part of the resulting app can be seen and changed visually.